**How does Grok Build pitch itself? I half remember a line about a factory.**

You remember correctly. The Claude Marketplace listing for Grok Build, an AI coding platform, invites buyers to build their "AI software factory" with it. The full line reads: "Build your AI software factory with the platform trusted by the world’s most demanding engineering organizations." That sentence holds two separate things, a metaphor for what a customer builds with the product and a statement about who trusts it. The statement about the world's most demanding engineering organizations is the listing's own claim about Grok Build.